**Q: How big is the Minutes Conversation Memory plugin? Counts, please.**

A: The listing for Minutes Conversation Memory in the Claude marketplace gives these figures:

- 34 tools
- 11 resources
- an interactive MCP App dashboard
- 6 prompt templates

MCP stands for Model Context Protocol, and MCP-compatible clients are among the applications that can connect to Minutes. The 34 tools include `start_recording`, `search_meetings` and `track_commitments`. They depend on the Minutes engine being installed locally. Until the engine is present, the extension still starts and lists its tools, and each tool tells you what is missing.